The brand-voice-enforcement skill in Tribe AI's Brand Voice plugin tells Claude to calibrate against its before/after examples in five steps. First, match the content type to the closest example. Second, note which voice attributes are most active for that type. Third, apply the tone settings: formality, energy and technical depth. Fourth, check the "We Are Not" boundaries and make sure the content doesn't cross them. Fifth, verify terminology compliance, meaning that preferred terms are used and prohibited terms are absent.